For the admin screen of a school-bus routing tool, a developer wants a row for each recurring agent job showing its identifier, its state, its last run and its next runs. He was about to compute those values himself.

Creating a Claude Managed Agents scheduled deployment (beta, header `managed-agents-2026-04-01`) returns a deployment object with fields for each of them:

```json
{
  "id": "depl_01xyz",
  "status": "active",
  "paused_reason": null,
  "schedule": {
    "type": "cron",
    "expression": "0 20 * * 5",
    "timezone": "America/New_York",
    "last_run_at": null,
    "upcoming_runs_at": ["2026-05-09T00:00:00Z", "2026-05-16T00:00:00Z", "2026-05-23T00:00:00Z"]
  }
}
```

Deployment IDs begin with the `depl_` prefix. `status` and `paused_reason` sit at the top level, here `"active"` and `null`. The `schedule` object shows the cron settings together with `last_run_at` and `upcoming_runs_at`, the list of next fire times. Those times reflect the exact configured schedule, while actual execution is jittered and can start up to 9 minutes late.